A skill in the Claude for Manufacturing plugin that mentions "the ERP" needs to know which system that phrase points to at a given plant. There are two candidates, Oracle NetSuite and Infor M3, and each plant runs just one. The answer is recorded on the `### Systems` line of the plant's profile. This definition applies to every skill in the plugin and is written in the shared file `shared/erp-connectors.md`, in the anthropics/claude-plugins-official repository.